A developer who uses Claude Code from a Claude Pro or Max account may wonder which data-deletion rules cover that use. The account's plan decides it: Claude Code used by an account on a consumer plan is treated together with the consumer products themselves, such as Free, Pro and Max. The rules that govern all of these are Anthropic's consumer policy on deleting data sent via Claude, which is separate from the documentation for commercial products like Claude for Work and the Anthropic API.